**Q: Why doesn't the dashboard pop up in my browser after `/start`? I expected the productivity plugin to launch it for me.**

A: The `start` skill in Anthropic's productivity plugin tells Claude not to use the shell commands `open` or `xdg-open` for the dashboard. The reason it gives is that in Cowork, Anthropic's agentic desktop application, the agent runs in a VM (virtual machine), so shell open commands won't reach the user's browser. The skill instead has Claude tell you:

"Dashboard is ready at `dashboard.html`. Open it from your file browser to get started."

You then open the file yourself. If `dashboard.html` was missing, the skill has Claude copy it to the current working directory beforehand.